A small game studio has an agent that tidies build scripts overnight. Each morning, Tomás, the studio's technical director, wants two things: confidence that the agent stayed within limits the team chose, and a way to look back at what it actually did.

Agents built with Claude Managed Agents already work in isolated sandboxes, so isolation is the starting point. What Anthropic added in its Sep 28, 2026 changelog entry is the option to use NVIDIA OpenShell as the runtime for a self-hosted sandbox, available in public beta. With OpenShell in that role, a team can limit what an agent can do and review what it did.

For Tomás, the route is to use a self-hosted sandbox for the Managed Agents work and make OpenShell its runtime. That covers both of his morning questions: the limits and the record.